**AKS sandboxes that won't start in `closed` or `gateway` mode**

One cause of self-hosted Claude Managed Agents sandboxes failing to start on Azure Kubernetes Service (AKS) in these egress modes is a reachable per-node DNS proxy that AKS may have switched on by itself. That proxy is LocalDNS. All pools able to host sandboxes or the egress gateway need it off. The fix is Microsoft's LocalDNS template, stored as `localdns.json` with `Disabled` as its top-level `mode`, and passed to `az aks nodepool add` or `az aks nodepool update` with this flag:

```text
--localdns-config ./localdns.json
```

Expect running commands to stop when an existing pool is updated, since its nodes are reimaged. Files in `/workspace` survive.